`usage_report`, `cost_report`, `user_usage_report` and `user_cost_report` under `/v1/organizations/analytics/` are legacy reports for Claude Enterprise organizations. They have the same limits as the newer beta `/analytics/usage` and `/analytics/cost` endpoints: an earliest date of 2026-01-01, a 456-day lookback and a data delay of 4 to 24 hours. For that reason they don't help with same-day reads or with dates before 2026.